**Q: With a Claude Fable 5.1 advisor configured in Claude Managed Agents, every piece of advice comes from Fable 5.1, correct?**

Nearly all of it did in Anthropic's test, with a few exceptions. On August 30, 2026, Anthropic ran the Chartography chart-reading benchmark twice with Claude Opus 5 at low effort as the executor (the model doing the work) and Claude Fable 5.1 as the Managed Agents advisor (the model it consults). Of the advisor's 219 replies, 4 came from Claude Opus 5 instead. In each of those cases, a production safety filter had stopped the advisor's own reply.

The executor consulted the advisor on 88% of tasks in each run. The two runs scored 63.0 and 67.0, a mean of 65.0, at $0.47 USD a chart.